**Q: What are "artifacts" in Claude Code? I keep seeing the word and don't know what it refers to.**

An artifact in Claude Code is a live, interactive web page that captures a session's work in progress and can be shared with your team. Anthropic announced the feature on June 18, 2026. A session might be investigating an incident, refactoring a service or analyzing months of data, and the artifact turns that work into a page that updates itself as the session continues. Anthropic's examples include pull request walkthroughs, system explainers, dashboards that you can filter and sort, and release checklists that fill themselves out as work gets done.